The Activity Feed in the Compliance API does not record changes that users make to scheduled tasks. Creating a task, editing it, and deleting it all go unrecorded there. A Claude Enterprise organization that retrieves Cowork scheduled task runs through the remote session list therefore cannot use the feed to build a history of the tasks themselves.